An integer field blocks the maker of a stargazing app: the Go compiler rejects the decimal value that they want to try in one key of a Claude API request. They consider dropping the typed struct and building the body by hand.

Request structs in the Anthropic Go SDK have a `.SetExtraFields(map[string]any)` method for cases where the API specifies one type and the caller wants to send another. It puts non-conforming fields into the request body, and when an extra field's key matches a struct field, the extra field overwrites it. On an illustrative request struct `p` whose `x` is an int:

```go
p.SetExtraFields(map[string]any{
	"x": 0.01, // goes out as a float
})
```

For security reasons, `SetExtraFields` should receive trusted data only. A constant in the app's code qualifies, while text typed by users should stay out of that map.